Workload Identity Federation (WIF) is a way for workloads to authenticate to the Claude API. A workload presents a short-lived identity token issued by the developer's own identity provider. With SPIFFE, the CNCF standard for workload identity, that token is a JWT-SVID, an ordinary signed JSON Web Token. The workload sends it to Anthropic's token-exchange endpoint, and a successful exchange returns an `access_token` that starts with `sk-ant-oat01-`. Setting up WIF involves three Anthropic-side concepts: service accounts, federation issuers and federation rules.